# Plan review: cleaning up an overloaded tutoring memory store

A developer submitted this plan for a tutoring app on Claude Managed Agents, where one memory store (a beta feature for cross-session memory) serves every student. Reviewer comments follow each line.

> "Run a dreaming session so the store gets smaller."

It won't. A dreaming session consolidates fragmented content into a separate new output store and leaves the original unmodified. Add two steps: move sessions to the output store, then archive or delete the original.

> "Archive the old store for now and reopen it if students complain."

Archiving is one-way, with no unarchive. After `client.beta.memory_stores.archive(store.id)` in Python, the store is read-only, new sessions can't attach it, and listings omit it unless `include_archived` is `true`.

> "Or delete it, since the version history will survive."

That holds for deleting a single memory, whose versions stay in the store subject to the 30-day retention period. Deleting the store is different. `DELETE /v1/memory_stores/{memory_store_id}` (Python `client.beta.memory_stores.delete()`, TypeScript `client.beta.memoryStores.delete()`) is permanent and removes every memory and every version.

> "We have no way to trim individual entries."

`DELETE /v1/memory_stores/{memory_store_id}/memories/{memory_id}` prunes one stale or redundant memory:

```python
client.beta.memory_stores.memories.delete(
    mem.id,
    memory_store_id=store.id,
)
```

Ruby uses the same method name, `client.beta.memory_stores.memories.delete()`. Java has `client.beta().memoryStores().memories().delete()`, PHP has `$client->beta->memoryStores->memories->delete()`, and Rust has `client.beta().memory_stores().memories().delete()`.

> "Afterwards, keep one store for everything."

This recreates the problem. Each store has its own 10,000-memory limit, so the recommended layout splits content into one store for each user, one for shared domain knowledge, and one for project-specific context. For this app, that means a store per student, a shared store of subject knowledge, and a store for course-specific context.